**Worked example: conflicting workarounds in `/customer-research`**

Suppose a support agent uses the `/customer-research` skill from Anthropic's customer-support plugin to ask for the known workaround to a bug. A knowledge base article gives one workaround, a support ticket and a chat thread give another, and a forum post suggests a third.

The skill's source tiers weigh each item. The article is Tier 1 (official internal docs, knowledge base, policies), rated High unless clearly outdated, so its date needs checking. The ticket is Tier 2, alongside CRM and meeting notes, rated Medium-High because it may be subjective or incomplete. The chat thread is Tier 3, with email and calendar notes, rated Medium as informal and possibly out of context or speculative. The forum post is Tier 4, with web and third-party docs, rated Low-Medium because it may not reflect this situation. Any inference, analogy or best practice would be Tier 5, rated Low and flagged as inference, not fact.

For the disagreement, Claude is told to note it explicitly, identify which item is more authoritative or more recent, present the competing perspectives with context, and recommend a resolution. A customer-bound answer uses the most conservative option until the conflict is resolved.

Contradictory information is a marker of Low Confidence, as are inferred answers and outdated or potentially unreliable sources, and such answers should be verified before sharing with the customer. Had nothing relevant been found, or had unavailable specialized knowledge been required, the level would be Unable to Determine, with a recommended expert or team.

Contradiction is also grounds to escalate or verify. So are an answer that could set a precedent or create expectations, missing specialized expertise, and an at-risk customer whose situation a wrong answer could worsen.